**Semgrep for Claude Code: What the Plugin Is and What It Analyzes**

Semgrep is a plugin for Claude Code that appears in the claude.com plugin marketplace. Its stated purpose has two halves. It catches security vulnerabilities in real time as Claude writes code, and it guides Claude to write secure code from the start.

The detection half rests on Semgrep's static analysis engine, which is the component that scans code for security problems. The plugin integrates that engine directly into the Claude Code workflow, so files are scanned automatically after every edit. The marketplace listing gives three examples of what these scans look for: injection flaws, hardcoded secrets and insecure patterns.

A second link to Semgrep runs through Semgrep's MCP server. The plugin connects to this server, and the connection gives Claude access to Semgrep's full analysis capabilities. Three of those capabilities are named:

- SAST stands for static application security testing.
- SCA stands for software composition analysis.
- Secrets detection is the third named capability.

All three draw on a common foundation. According to the plugin's marketplace listing, they are "powered by Semgrep's extensive rule library with minimal false positives." A false positive is a finding that flags a problem where none exists, and the statement that these are minimal is the listing's own description of the product.